An operations developer named Kwame is building an internal assistant on Claude that must reach three places: the company's code on GitHub, its infrastructure on AWS, and a database. His first plan was a single large module of home-made adapters, one set per system, all written from scratch.

Model Context Protocol (MCP) offers a different layout. In MCP, each MCP Server is an interface to an outside service, and GitHub, AWS, and databases are typical examples. The MCP Server wraps the service and provides pre-built tools that a developer can use immediately. Kwame makes his own server the MCP Client, the side that connects to MCP Servers, and connects it to an MCP Server for each system. The GitHub tools live in the wrapper around GitHub, and the same pattern holds for AWS and the database.